Tomás, a data analyst who rarely writes TypeScript, wants the left side of the Deal Desk app to show the conversations that exist with the research agent. Deal Desk is the M&A research app built in Anthropic's Claude Managed Agents workshop, and this is its TODO 1, described as the smallest possible call. In `app/api/sessions/route.ts` he asks the SDK for a page of up to 30 Managed Agents sessions and sends back the page's `data` field as JSON:

```ts
export async function GET() {
  const page = await client.beta.sessions.list({ limit: 30 });
  return Response.json(page.data);
}
```

Because the left rail polls this route, he does not have to refresh the browser. The error clears on its own, and sessions appear once the call works.